The numbers 1, 2, 5 and 6 mark primary links in HubSpot CRM: contact → company, company → contact, deal → company and company → deal, in that order. The same four directions without the primary designation use 279, 280, 341 and 342. Between deals and contacts, 3 runs from deal to contact and 4 runs from contact to deal. All are built-in association type IDs listed by the `hubspot` plugin in Anthropic's `claude-tag-plugins` repository, which advises confirming an uncertain ID through `GET /crm/v4/associations/{from}/{to}/labels`.